Containers are down on the retired host at a podcast network, yet the tokens it used to link Claude to the episode archive haven't been touched. The engineer also recalls reusing one token on a second host during a rushed weekend.

After a departing install of a Claude Enterprise MCP tunnel is stopped, ask an Owner (Owner or Primary Owner) to revoke its tokens. The Owner finds them by name on the tunnel's page. They are the install's own connect token and any setup token that it got.

The reused token is the exception. If another install shares the connect token, keep it for now, complete the remaining removal steps, and replace the token on that other install after the last step. Giving each install its own connect token avoids this case, because revoking one keeps the others connected.